**Which settings can cut off a Claude stream in the Anthropic Ruby SDK? I want the full picture before we ship.**

There are two, and they measure different things. `stream_idle_timeout` watches for silence: once a stream has started, it fails after 5 minutes with no data unless you change that default. `timeout` watches total length: if you set one on the client or in `request_options`, any stream running longer than that value is ended, even while data is still arriving.

```ruby
anthropic = Anthropic::Client.new(
  timeout: 900,            # a stream ends after 900 seconds
  stream_idle_timeout: 60  # a started stream fails after 60 seconds with no data
)
```

Both take seconds, and both can be set on the client or per request.